`otel.SetTextMapPropagator(propagation.TraceContext{})` registers the OpenTelemetry propagator, the piece that writes trace context into request headers. The line is needed because OpenTelemetry for Go registers no propagator by default. If it is omitted, the Anthropic Go SDK sends no `traceparent` header, and spans produced by the Claude API cannot join the trace.

```go
otel.SetTracerProvider(provider)
otel.SetTextMapPropagator(propagation.TraceContext{})
```